**How do I see which identity providers my org has registered for workload identity federation? Is there an API call for that?**

Yes. The Claude API has a List Federation Issuers endpoint for this: send a `GET` request to `/v1/organizations/federation_issuers`, and it lists the federation issuers in your organization. An issuer record has a name and an issuer URL, for example one named `github-actions` with the URL `https://token.actions.githubusercontent.com`.

Two conditions apply. The call needs an OAuth access token with the `org:admin` scope, and Admin API keys are not accepted. Archived issuers are also left out of the results unless you add `include_archived=true` to the query string.